**Briefing: Webull in the Claude Marketplace**

**What it is.** Webull is a plugin listed in the Claude marketplace on claude.com. Its tagline reads "Your Global Multi-Asset Trading & Analysis Powerhouse". It connects a user's Webull account to Claude, and the user then explores global financial markets in natural conversation.

**What the listing claims.** Webull MCP is the name the listing gives the integration. The listing says that Webull MCP delivers institutional-grade market intelligence, and it names the ingredients as real-time data, deep analytics and portfolio visibility, combined with bank-level account security. It presents the result as a way for users to "research, monitor, and act with confidence." Those statements are claims made by the Webull listing.

**Analyst and company tools.** The plugin includes two tools with analyst in the name, `get_analyst_rating` and `get_analyst_target_price`, along with `get_company_profile`.

**Event tools.** Eight of the plugin's named tools start with `get_event_`. In alphabetical order they are:

1. `get_event_bars`
2. `get_event_categories`
3. `get_event_depth`
4. `get_event_events`
5. `get_event_instruments`
6. `get_event_series`
7. `get_event_snapshot`
8. `get_event_tick`

The fourth name repeats the word event, once in the prefix and once in the plural, and `get_event_events` is its exact spelling.